Scheduled tasks in Claude handle work that recurs on a regular timetable, such as variance commentary or a flash report. Compare every draft a task produces with its export before sharing it. These tasks run while nobody is watching, and Claude's safety guidance says not to schedule tasks that access sensitive files. A team that regards its export as sensitive should skip the schedule and run the saved skill, for example `/variance-commentary`, by hand after close.